A backend developer has just joined a team whose data lives in SingleStore. She already works in Claude Code and wants to look at the database from there, using something published by the database company itself.

The Claude plugin marketplace lists the SingleStore plugin, made by SingleStore. Its listing describes it as the "Official SingleStore plugin for Claude Code: hosted MCP, schema exploration, read-only Starter queries, and local Docker helpers." Those four parts cover her first tasks. The hosted MCP connection links Claude Code to SingleStore, schema exploration shows how the database is laid out, the Starter queries are read-only, and the Docker helpers concern running SingleStore locally.

She can get the plugin with the "Add to Claude" button on its marketplace page at https://claude.com/marketplace/plugins/singlestore.